A legal team may need to tell its CIO whether what lawyers send to Claude, and what Claude sends back, ends up training the models. For Enterprise Plan accounts working in Claude.ai (web and desktop chat) or in the Claude Cowork desktop application, Anthropic says that it trains on neither inputs nor outputs. It states this in the CIO FAQ of the Claude for legal adoption roadmap.